A 429 error while writing to an agent in the Claude Managed Agents beta can mean that too many writes arrived at that agent at the same time. A rejection also follows any attempt to modify an agent that has been archived. Apart from these limits, the update operation asks for little: a request carrying only `description`, for example, leaves the agent's other fields as stored, and a change in configuration produces a new `version`.